Event listeners come before the join in a Zoom Video SDK React Native app. They are registered at the very start, together with initialization of the SDK client/context. Next the session token is generated or fetched from the backend, and only after that does the app join the session and set up its media streams. While the session is active, the app handles participant, media and control events. The partner-built Zoom plugin for Claude records this four-stage sequence as "Confirm Lifecycle Order" in its Video SDK React Native 5-Minute Preflight Runbook.